**How many main help resources does an API developer have?**

Three is the number to remember. A developer who gets stuck while building with Claude, and who wants assistance from Anthropic, can currently turn to three main resources. Anthropic maintains them for users of the Claude API. When the developer needs to reach Anthropic's Support team itself, contact options exist in both the Help Center and the Claude Console.